Attaching `AnthropicReadOnlyAccess`, `AnthropicInferenceAccess` or `AnthropicLimitedAccess` to a principal on Claude Platform on AWS gives it permission to download batch results from `GET /v1/messages/batches/{id}/results`. Each of these managed policies contains a `Get*` wildcard, and that wildcard matches the IAM action behind the results route. The same action also permits reading batch metadata at `GET /v1/messages/batches/{id}`. Its name is `GetBatchInference`.